**Q: What is CONNECTORS.md for, and does my Cowork plugin need one?**

Create it when your plugin references external tools by category, such as chat or project tracker, rather than by specific product. The file sits at the plugin root. The template in Anthropic's create-cowork-plugin skill first explains that plugin files use `~~category` as a placeholder for whatever tool the user connects in that category, and describes plugins as tool-agnostic. It then gives a table with four columns: Category, Placeholder, Included servers and Other options.

```markdown
| Category | Placeholder | Included servers | Other options |
| --- | --- | --- | --- |
| Chat | `~~chat` | Slack | Microsoft Teams, Discord |
| Project tracker | `~~project tracker` | Linear | Asana, Jira, Monday |
```